Novelist Henrik can feel when a paragraph is wrong, but he has never written down why. His standards live in his gut, which leaves him with nothing explicit to hold a draft against.

The inner loop in Claude Academy's course "AI Fluency for creative work" addresses this gap. It pairs two competencies of the AI Fluency Framework, Description and Discernment, and turns them on the creator's own practice. First comes articulation: Henrik would state what he does, how he does it, and how he works. He would then use that account to create explicit standards for evaluating work. The course lists the ability to describe a practice across what one makes, how one makes it and how one works among its learning outcomes.